**Q: I come back from site visits with a voice recording and a phone full of pictures. Can Claude for small business turn that into a bid?**

Yes, the proposal workflow in Anthropic's Claude for small business starts from those inputs. You send Claude a voice memo and photos from the site visit, and it returns a proposal laid out in your own format. The pricing is drawn from your last three deals. Your approval is the condition for the final step: the proposal is ready for signature once you approve it. Anthropic presents this workflow under the heading "Win the work."